**Q: If I join a Zoom Video SDK for Web session that's already running, the SDK draws everyone's video for me automatically, right?**

It doesn't. In the Zoom Video SDK for Web, the videos of participants who are already present do not render automatically when you join mid-session. Your app has to do it manually: get the participant list from `client.getAllUser()`, iterate over all users, and attach their video. The method for attaching is `attachVideo()` on the media stream from `client.getMediaStream()`, not the deprecated `renderVideo()`. `attachVideo()` returns an element that you then append to the DOM. The partner-built Zoom plugin's Video SDK Web reference (anthropics/knowledge-work-plugins) flags this mid-session behavior as important.